A beekeeping log app lets Claude call functions for local conditions and local time, and their descriptions travel unchanged with every message. The developer plans a loop that tags each function for reuse, one at a time.

With prompt caching in the Claude Messages API, one marker is enough. Placing `"cache_control": {"type": "ephemeral"}` on the last tool in the `tools` array caches that tool and all tools defined before it as a single prefix.

```json
"tools": [
  {
    "name": "get_weather",
    "description": "Get the current weather in a given location",
    "input_schema": {
      "type": "object",
      "properties": { "location": { "type": "string" } },
      "required": ["location"]
    }
  },
  {
    "name": "get_time",
    "description": "Get the current time in a given time zone",
    "input_schema": {
      "type": "object",
      "properties": { "timezone": { "type": "string" } },
      "required": ["timezone"]
    },
    "cache_control": { "type": "ephemeral" }
  }
]
```

Here `get_weather` has no marker and is still cached, because it precedes `get_time`.